`rerank_response.results` is the list that the Claude Cookbook's contextual retrieval guide (September 13, 2024) loops over after calling Cohere's `co.rerank` in Python. Two attributes of each item `r` matter. `r.index` gives the candidate's position, which is used to look up the chunk in `semantic_results`, the list originally returned by the vector search. `r.relevance_score` is stored as that chunk's score. The loop builds `retrieved_docs` from the chunk metadata and the score:

```python
retrieved_docs = []
for r in rerank_response.results:
    original_result = semantic_results[r.index]
    retrieved_docs.append(
        {"chunk": original_result["metadata"], "score": r.relevance_score}
    )
```